New hires in a contact's team suggest that budget may be available and point to an expansion opportunity for the seller. The hiring is treated as evidence of company expansion, which is grouped with job changes, promotions and title changes as a job/professional signal. This interpretation comes from the Contact Signals guide in the Common Room plugin, the partner-built plugin that connects Claude to Common Room's MCP server.